`leave-tracker` is a weekly agent in the Employment Legal plugin for Claude. It monitors open employee leaves that carry hard legal deadlines and fires decision-point alerts. The plugin's listing names the leave types it covers: FMLA (the Family and Medical Leave Act), state equivalents such as CA CFRA and NY PFL, USERRA, and ADA (Americans with Disabilities Act) leave as accommodation.